Batch API jobs don't get Zero Data Retention (ZDR) in a workspace on Enterprise Frontier Safeguards (EFS), Anthropic's beta offering with customer-owned storage. Anthropic stores each batch's prompts and responses outside the customer's bucket for up to 29 days. For some organizations the Batch API isn't usable in an EFS workspace at all. Whichever case applies, each request can be sent on its own through Claude's Messages API instead.